**Jagged pruning: measured result on the Claude API**

Jagged pruning (jagged compaction) lets bulky tool results accumulate and then drops them client-side in one pass, so the message array stays byte-identical between prunes. In the Claude Cookbook cost optimization example published August 9, 2026, an insurance claims agent pruned only at claim boundaries with `cache_control={"type": "ephemeral"}`. The run cost $1.2820, which was 29% cheaper than the unmanaged loop. At the first boundary, context fell from 149,429 to 14,446 tokens, and 13,237 prefix tokens were still read from cache. With models that run a preserved thinking check, such pruning invalidates later thinking blocks and can get the next request rejected.